A logistics company's IT team once gave its dispatch group its own access rule for a route-planning plugin. The pilot is over, and the team's cleanup script needs to drop that one rule while keeping the plugin.

The Plugins API, available to Claude Enterprise organizations, handles this with `DELETE /v1/organizations/plugins/{plugin_id}/installation_settings/{target}`. An installation setting controls who can use an organization-owned plugin, and the target is either the literal `organization` or a group's `rbac_group_` ID. The call removes that one target's setting. It needs an Enterprise Admin API key with the `write:plugins` scope.

A cleanup script should not look at the plugin's `updated_at` to confirm the change, because the removal leaves that timestamp alone. The removal is recorded on the Activity Feed.